**Q: `Approve` on a spend limit increase request gave me an `...ApproveResponse`, so I figured denying one returns a matching `...DenyResponse`. Correct?**

The two return types are not symmetrical in the Anthropic Go SDK (anthropic-sdk-go). `client.Organization.SpendLimits.IncreaseRequests.Approve` has its own response type, `*anthropic.OrganizationSpendLimitIncreaseRequestApproveResponse`, but `client.Organization.SpendLimits.IncreaseRequests.Deny` returns the request type itself, `*anthropic.SpendLimitIncreaseRequest`, plus an `error`. To deny a request, pass a `context.Context`, the request's ID string, and a body of type `anthropic.OrganizationSpendLimitIncreaseRequestDenyParams`. The SDK sends a POST to /v1/organizations/spend_limit_increase_requests/{spend_limit_increase_request_id}/deny.

```go
// body: anthropic.OrganizationSpendLimitIncreaseRequestDenyParams
var req *anthropic.SpendLimitIncreaseRequest
req, err := client.Organization.SpendLimits.IncreaseRequests.Deny(
	ctx, spendLimitIncreaseRequestID, body,
)
```